Asking Claude to modify a design system, meaning the brand and style templates used for designs and slides, works in Claude Desktop on third-party (3P) only while design systems are on. Version 20.10192.0 and later accept such requests in a chat, a task, or a Code session that runs on the computer, for design systems added on that computer. Once an administrator turns design systems off, Claude can no longer make those changes. The off switch is `artifactsDesignSystemsEnabled` set to `false`, available in Claude Desktop 19.9903.0 or later.